**Q: Users of my app can pick a different Claude model from a dropdown mid-chat. When should the choice take effect to waste the least cache?**

Prompt caches on the Claude API are per-model, so switching mid-conversation breaks the cache: the new model cannot read what the old one wrote. The cheapest moment is one where the cache is going to break anyway. Two qualify: between conversations, and the first request after a compaction, when the history has just been condensed. Avoid the request that triggers the compaction; wait for the one following it.

For your dropdown, that means holding the selection until the next conversation or the first post-compaction request. A top-level `effort` change belongs at the same points, since it should also be treated as restarting the cache.